**How do I remove a single memory from a memory store when I'm calling the Claude API through Amazon Bedrock?**

Use the Delete a Memory endpoint, which is a beta endpoint of the Claude API on Amazon Bedrock. Send an HTTP `DELETE` request whose path names both the memory store and the memory inside it:

```
DELETE /anthropic/v1/memory_stores/{memory_store_id}/memories/{memory_id}
```

Each request removes one memory from the store that you name. The path on Amazon Bedrock begins with `/anthropic/v1/`, so include that prefix when you build the URL. A successful call answers with HTTP 200 and a confirmation object whose `type` is `memory_deleted`.